The `ant` CLI, the command-line tool for the Claude API, supports scripting and automation patterns and can be used from Claude Code. One automation pattern involves `ant apply` (CLI version 1.30.0 or later), which keeps API resources in sync with files in a repository. With no terminal available, as in a CI job, the command can't ask for confirmation, so the `--yes` flag is required to apply changes:

```bash
ant apply --yes .
```